**Version 0.2.0-beta.4 of the Anthropic Go SDK**

Version 0.2.0-beta.4 of the Anthropic Go SDK (`anthropic-sdk-go`), released 2025-05-18, added support for custom HTTP clients, reading the base URL from an environment variable, param struct overrides, and an escape hatch to omit required param fields. It also carried breaking changes: the `resp` package was renamed, array variant, union variant and core function names changed, and param subunions were reworked with types deduplicated.